**What does `files.download` give back?**

*I expected a string or a saved file when pulling a Claude Managed Agents output through the SDK. Logging the result shows an object instead. Did I call it wrong?*

The call is probably fine. `client.beta.files.download(id)` returns a `Response` object, and the file's contents come from that response. In TypeScript syntax:

```ts
const response = await client.beta.files.download(id); // Response
```

Underneath is the Files API Download operation, `GET /v1/files/{id}/content`. The `/content` suffix matters when you call HTTP directly, because plain `GET /v1/files/{id}` retrieves metadata. To find which files a session wrote to `/mnt/session/outputs/`, list them first with `client.beta.files.list({ scope_id, betas: ["managed-agents-2026-04-01"] })`.